Hannah's document-conversion service handles only PDFs and Word files, but the repository it runs in holds many other packaged procedures from other teams. She wants the agent's main conversation to choose between just the two that matter.

The Claude Agent SDK's `skills` option takes a list of Agent Skill names and lets Claude invoke only those. With skills named `pdf` and `docx`, the Python version is:

```python
options = ClaudeAgentOptions(skills=["pdf", "docx"])
```

and the TypeScript version is:

```typescript
const options = { skills: ["pdf", "docx"] };
```

For skills she wrote herself, each entry is the skill's directory name, and the list takes exact names only. The restriction doesn't extend to subagents or to dispatch by sending `/<name>` in a prompt.